**I set `permission_policy: { type: "auto" }` on my Claude Managed Agents toolset, thinking "auto" meant it never asks. My overnight TypeScript job runs unattended. Can I just approve whatever pauses?**

The `auto` policy doesn't mean approval is never requested. Under it, a tool call can pause and wait for your approval, and your application's event loop, the code reading the session's event stream, is what answers.

Don't approve everything: answering `allow` to every paused call is never the right design. For a run that nobody is watching, such as your overnight job, answer `deny`.

The policy appears in the `default_config` of the `agent_toolset_20260401` entry passed to `client.beta.agents.create`:

```typescript
default_config: { enabled: true, permission_policy: { type: "auto" } },
```